**Many failures, one broken conversation**

A dashboard that adds up failing Claude API requests can report many failures where just one conversation broke once. On models with preserved thinking, including Opus 5.5 and Claude Haiku 5.5, a `thinking` block invalidated by an edit fails afresh each time it is resent, so request totals overstate the harm. To judge a repair, record whether each conversation lost its reasoning and the turn where that happened. That per-conversation count is the number to track for preserved-thinking breakage.